**Who ships Claude Desktop updates in a Claude for Government fleet**

Whether an agency hands out Claude Desktop updates through its own process determines how one Claude for Government setting is handled. If it does not, updates simply stay on. If it does, the documented profile key must be added, and the matching setting on the Config page must be both set to block and locked. The setting in question is automatic updates.